Worried about tuning on her held-out questions, a developer improving a warehouse inventory assistant changes the runner to throw away those transcripts. Later she has nothing to show for a before-and-after comparison.

The `/claude-api hillclimb` workflow improves a Claude-powered app against a fixed eval split into train cases, which are read while iterating, and test cases, which are held out to measure the result. The wall between them is enforced at hand-off: the Analyze step, where failures are read and a change is proposed, passes along only the train files.

Withholding test traces from disk is the wrong place to enforce it, because the report and the final before/after pairs need those traces. The inventory assistant's runner should write every case's transcript, train and test alike, to `vN/traces/<id>_rep<k>.json` in the round's directory, and restrict only what the analysis receives.